**Q: I'm getting a `peer react@"^18.0.0"` error with the Zoom Video SDK UI Toolkit. My reading is that my React version has to match what the toolkit package asks for. Is that the fix?**

Your reading is correct. For that error, the `ui-toolkit/web` skill in the partner-built Zoom plugin (anthropics/knowledge-work-plugins) says to use the React version required by the installed UI Toolkit package. You find that version by checking the package's peer dependencies, where it declares the React version it expects.

React 18 is the common requirement, but the skill notes that React support depends on the UI Toolkit version. Check the peer dependencies of the `@zoom/videosdk-zoom-ui-toolkit` version in your project and use the React release named there.